Elicitation language is the system prompt text that gets Claude Fable 5 to use `send_to_user`, a tool for showing the user a verbatim message mid-task. The definition alone is insufficient, since Claude Fable 5 rarely calls the tool without such an instruction:

```text
Between tool calls, when you have content the user must read verbatim (a partial deliverable, a direct answer to their question), call the send_to_user tool with that content. Use send_to_user only for user-facing content, not for narration or reasoning.
```

Over-calling the tool for content not meant for the user defeats its purpose.